Omar's team relies on Claude's automatic comments on new pull requests, and he is now writing approval rules for the repository. He wants those reviews to continue. To keep Code Review's automatic reviews under a Claude Approvals policy, he names the `claude/code_review` classifier in `.claude/approvals.yml`, in a rule that matches the files he wants reviewed. He can list it under `advisory`, which runs it without making the rule depend on its answer, or read it in an `if` condition.

```yaml
# under rules
  - purpose: "Claude reviews all app code."
    paths: ["app/**"]
    advisory: [claude/code_review]
    verdict: { claude: comments, seats: 2 }
```

If a rule that names a classifier has an `if` or is in observe mode, where the check only shows what the rules would decide, the rule needs a `verdict`. Omar can be billed for a review at each push, even where Code Review is set to review less often.